Running the tool-providing server on the same machine as your application is the arrangement seen most often with the Model Context Protocol (MCP). When the MCP client and the MCP server share a machine this way, they pass messages to each other through standard input/output. A locally running GitHub MCP server connected to the client inside your application server is one example. MCP also supports other communication methods, so this setup is common rather than required.